A release manager watches the pull request backlog grow as agents write more of the code, and he wonders how far an agent should be allowed to go on the way to shipping. For Stage 5 (Deploy), Anthropic's AI-native SDLC playbook sets out three principles: review runs in both directions, governance is enforced as the agent acts, and the agent does everything up to the production gate and nothing past it. In the playbook's PR review play, "both directions" means Claude reviews incoming PRs against the organization's policies and also addresses review comments on its own PRs. All PRs get an identical set of review passes, with findings ranked by severity. His reviewers then focus on intent and risk: whether the change does what the plan intended, and whether the risk is acceptable.